Before any work begins, clients of a garden-design studio want to see the stages that the agent has laid out for their job. The C# developer currently asks the agent to list them in chat and parses the reply.

Claude Managed Agents (beta, header `managed-agents-2026-04-01`) delivers that list as data. When the agent has dynamic workflows turned on, `workflow_run.*` events arrive on the session's stream, and `workflow_run.created` reports a new workflow run. It includes `phases`, the phases declared for the run, together with `workflow_run_id`, `name` and `description`.

In C# and Go these fields are `Phases`, `WorkflowRunID`, `Name` and `Description`. The studio's app can read `Phases` for the stage list, use `Name` and `Description` as the heading, and store everything under `WorkflowRunID`.